**The `inference` block: steps to apply a new provider**

The `inference` block in the settings file tells a self-hosted Claude Managed Agents server which provider to call. Applying a new one takes four steps:

1. Add the provider's `inference` settings to the settings file.
2. Supply the provider's credential to the server.
3. Restart the servers.
4. Check the provider.

Docker Compose has an exception at step 3. If step 2 edited `.env` or `docker-compose.yml`, run this command, since a restart doesn't reread either file:

```bash
docker compose up -d
```